Three situations force re-authentication of the Sentry MCP vault credential in the Sentry triage quickstart for Claude Managed Agents: a grant revoked in Sentry, a lapsed upstream Sentry session, or a rejected refresh token. In each of them the exchange of the refresh token stops succeeding. Two signals follow. Any registered webhook receives `vault_credential.refresh_failed`, and the next run ends in `mcp_authentication_failed_error`.